For the most prompt cache hits in a Claude API conversation with thinking blocks, a developer retains all of them by passing `"all"`. To retain thinking for only a set number of recent assistant turns, the developer passes a count above 0, such as `{"type": "thinking_turns", "value": 3}`. Either value goes in the `keep` option of a `clear_thinking_20251015` edit. That edit belongs to context editing, a beta feature enabled by the `context-management-2025-06-27` header.